A call to Claude errors out in production, another takes far longer than expected, and nobody is sure where the tokens are going. All three problems call for a record of what happened across Messages API requests, tool uses, and Managed Agents sessions. The Claude API and the Anthropic SDK can produce that record through OpenTelemetry (OTel) tracing, which supports debugging failed or slow requests and tracking token spend and latency.